Why multiply by two when slicing a Claude conversation for summarizing? In Anthropic's Python example, every question adds a `user` message and an assistant reply to the history, and that pair is what the program calls a turn. Preserving two turns means stepping back four messages from the end, computed as `split = -2 * KEEP_TURNS` with `KEEP_TURNS = 2`. The preserved part then opens on a `user` message. The example demonstrates keep-tail compaction, in beta on the Claude API.